**Q: I assumed that when the Clinical Trial Forecast skill scopes a project, Claude searches online for news about the trial first. Is that how it works?**

A: No. The scoping step of the Clinical Trial Forecast skill, in Anthropic's anthropics/life-sciences repository, has no web access on purpose. Its prompt, `forecast_scope.md`, tells Claude to use only the input files (the request in `question.md`, the trial's registry record and any background the person supplied) together with what a specialist already knows. It also gives the instruction "Do not narrow early." The evidence gets wider in later steps, which draw on the run's files, and on outside sources only when the person allowed them.